The precedent transactions step of the initiating-coverage skill's Task 3 valuation workflow (anthropics/financial-services), an optional step used only when M&A is relevant, tells Claude to search for 5-10 M&A deals. The deals should be in the same industry, from the last 3-5 years, of similar size (0.5x to 2x the target's size), and cover announced and closed deals. The example table has columns for date, target, acquirer, deal value, LTM (last twelve months) EV/Revenue, LTM EV/EBITDA, premium and rationale, and it ends with a median row.